The session-level event stream of a Claude Managed Agents (beta) multiagent session is called the primary thread. In such a session a coordinator agent delegates to subagents, each running in its own thread. The primary thread shows the coordinator's trace together with a condensed view of the subagents: their thread status transitions and cross-thread messages. It doesn't carry every subagent tool call. The per-thread endpoints, such as `GET /v1/sessions/{sid}/threads/{tid}/events` and `GET /v1/sessions/{sid}/threads/{tid}/stream`, show a specific subagent's full activity.